Threads in the Claude Messages API do not work with every request field or organization setting. Using `thread` alongside an incompatible one leads to status 400, and the culprit is named in `unsupported` if the error includes it. The caller can either modify the conflicting field or drop `thread` and submit the whole conversation. In `error.details.error_code`, this case appears as `thread_unsupported_request`.